**Agent view availability by plan**

Agent view in Claude Code is a research preview, according to Anthropic's changelog entry of May 11, 2026. It is offered on five plans: Pro, Max, Team, Enterprise, and Claude API. The feature lives in the Claude Code CLI, the command-line interface, where it lists a user's sessions on one screen and shows which ones need attention.